**Case comparison: one effort setting, two different verdicts**

Effort is a setting on the Claude API that trades cost for intelligence. On September 6, 2026, Anthropic ran two searches on tau2-bench retail with the Claude API skill's `hillclimb` command. Both had prompt caching on and were scored on 57 held-out tasks. Each tried `low` effort, and only one adopted it.

**Case A: Claude Opus 5.** The starting point passed 76.0% of tasks at $0.142 USD each. Moving from default effort to `low` brought the cost to $0.119 USD, a 17% reduction. The pass rate measured 77.2% on two runs and 77.8% on a three-run confirmation, so no quality was lost. Usage data explained the saving: the model made as many calls as before and wrote 34% fewer output tokens. The step was kept.

**Case B: Claude Sonnet 5.** This search started at 79.5% and $0.062 USD with default effort. A candidate had to stay at or above a floor of 45 of 57 (78.9%), and the cost gate was a 15% saving. `low` effort failed both tests. So did two prompt edits and the combination of effort with edits. Each scored 77.2% and saved between 10% and 14%. The search ended on its starting configuration after about 19 evaluation runs and $120 USD.

**Rejections inside the successful search.** Case A also discarded a candidate. After it had moved to Claude Sonnet 5 at `low`, it tested a prompt edit restricting human transfers to customers who ask for one. Three targeted cases started passing, ten others started failing, and the 71.9% score led to a revert.

The effect of `low` effort therefore differed between the two starting models on the same tasks, which is a reason to measure it on the model you run.